**Managed Agents: where do the tools actually run?**

*Quick one. If my agent runs a shell command or edits a file, what machine is that happening on?*

Inside a sandboxed container that Anthropic provisions. Claude Managed Agents creates such a container per session, a session being one run of an agent, and the agent's tools execute in it. So ten sessions of the same agent mean ten provisioned containers, because provisioning follows the run. You describe the sandbox through an environment config, which several agents can share. The exception is an environment of the `self_hosted` kind: there, the tools execute on a worker that you operate in place of Anthropic's container.